A crossword-clue generator in C# asks Claude for a puzzle theme as soon as it launches, then requests the clues. The author wants timing records for all of it, the opening request included, and is unsure what to subscribe to and where the setup belongs.

OpenTelemetry tracing in the Anthropic C# SDK covers this. The SDK emits spans, which are timed records of its calls, and a tracer provider receives them by adding the source name `com.anthropic.sdk.csharp*`. The asterisk at the end is part of the string passed to `AddSource`. Order matters as well: the provider has to be registered before the first SDK call that should be traced, so here it goes above the theme request.

```csharp
using var tracerProvider = Sdk.CreateTracerProviderBuilder()
    .AddSource("com.anthropic.sdk.csharp*")
    .AddConsoleExporter()
    .Build();

AnthropicClient client = new();
var message = await client.Messages.Create(parameters);
```